A manufacturing engineer is deciding whether to rely on a Claude plugin for the plant's morning report. She wants to know where its rules for suggesting schedule changes are written down, and whether anyone stands behind the code.

The plugin is Anthropic's Claude for Manufacturing, in the GitHub repository `anthropics/claude-plugins-official`. Its `daily-production-report` skill keeps those rules in a reference file at `plugins/claude-for-manufacturing/skills/daily-production-report/reference/reschedule-scope.md`. The file opens with an instruction to Claude: "Load this before proposing any schedule move." It covers what a proposal must contain and where it stops.

On support, the plugin's README is direct. Claude for Manufacturing is a reference implementation, not actively maintained or monitored, and not accepting contributions. Issues and pull requests may not receive a response, and the project is provided AS IS, without warranty.